How can a review script keep a listing from walking all the way down a deeply nested Claude Managed Agents memory store? Such a store (public beta) keeps text files across sessions under slash-separated paths, so listing it hierarchically means walking a tree. The walk can be bounded. The Claude API Python SDK method `client.beta.memory_stores.memories.list` has a parameter for exactly this limit, named `depth`, separate from the `path_prefix` parameter that scopes the listing.